**The `BetaIPAllowlist` object**

`BetaIPAllowlist` is the object that the Claude API's beta Get IP Allowlist endpoint (`GET /v1/organizations/ip_allowlist`) returns to describe an organization's IP allowlist. It has four fields. `type` is `"ip_allowlist"`, `enforcement` tells whether the list is enforced, `ip_ranges` holds the allowed ranges, and `ip_ranges_version` is an opaque version of those ranges.

```json
{
  "enforcement": {
    "admin_access": {
      "type": "any_address"
    },
    "type": "enabled"
  },
  "ip_ranges": [
    "192.0.2.0/24",
    "2001:db8::/48"
  ],
  "ip_ranges_version": "308c1d686d21b8f5ba8ad995ce27a5c68ffb2278b0979e6446406b4fdb02a5ae",
  "type": "ip_allowlist"
}
```